**An Opus 4.6 fast mode override that no longer has any effect**

Anyone still setting a fast mode override variable for Opus 4.6 in their environment will see no effect from it on Claude Code 2.1.160 or later. That release, dated June 2, 2026, removed the variable and left it as a no-op. Its exact name is `CLAUDE_CODE_OPUS_4_6_FAST_MODE_OVERRIDE`.